A solo founder of a concert-ticketing site has heard that Anthropic offers several ways to work with agents and cannot tell them apart. Two questions separate them: is the job writing her code, and if not, where should the agent run?

Her refund module needs refactoring. That is a coding task, and Claude Code is the agentic coding tool for delegating coding tasks to Claude.

She also wants an agent that reconciles venue seating data. If it should run in a process she operates, she builds it with the Claude Agent SDK. If she prefers not to run it herself, Claude Managed Agents runs agents in Anthropic's managed infrastructure.

All three work at a higher level than Anthropic's client SDKs, supplying the agent loop, tool execution and runtime that she would otherwise handle request by request.